**Getting a lookup's answer from your Ruby code to the agent**

An inventory check that your application performed for a Claude Managed Agents (beta) session is useless until the agent sees the answer. Assuming the request was not denied, and that any `ask` in `evaluated_permission` was confirmed before the check ran, wrap the answer in a text block and reference the requesting `agent.custom_tool_use` event (here `event`) by its id:

```ruby
reply = {
  type: "user.custom_tool_result",
  custom_tool_use_id: event.id,
  content: [{type: "text", text: "12 units in stock."}]
}
client.beta.sessions.events.send_(session.id, events: [reply])
```

The event type that does this delivery is `user.custom_tool_result`.